On Monday, a researcher in a biology lab spends an hour teaching his Claude agent how the lab names its samples and which data files to ignore. When he opens a new session on Tuesday, he has to explain all of it again, and he wonders whether there is a way to stop repeating himself.

This is the problem that the Code with Claude workshop "Agents that remember" takes up. Its description states it directly: "Every time you close a session, your agent loses everything it learned." In the workshop, participants wire persistent memory onto a Claude agent and use Dreaming to batch-consolidate past transcripts into structured recall. The description names two outcomes after 45 minutes: participants will have an agent that remembers across sessions, and they will know how to set this up for their own agents, which for the researcher means his lab assistant.